**Supporting an "undo" button on a threaded chat**

An application that lets users discard their most recent exchanges needs a thread with a shorter history. In the Claude SDK helper for message threads (beta), forking can't provide one, since every fork carries the entire conversation. Take the helper's params, trim the `messages` list to the turn you want to keep last, and pass the params to the method that creates a helper. Python exposes them as `thread.params`.